**Leaving a multi-line field with the arrow keys in a Claude Code mod**

In the terminal, the arrow keys can carry a user out of a Claude Code mod's multi-line text field. Pressing Up on the top row goes to the previous control, and pressing Down on the bottom row goes to the next one. Otherwise the two keys step from row to row inside the field. The element with this behavior is `Input` with a `rows` value of 2 or more, a prop that needs Claude Code v2.1.301 or later.

```javascript
Box({
  flexDirection: 'column',
  children: [
    Input({ key: 'note', label: 'Note', placeholder: 'Write a note', rows: 4, onSubmit: () => {} }),
    Button({ key: 'save', label: 'Save', onPress: () => {} }),
  ],
})
```